Why would a podcast network's tool misadd ad minutes from an episode rundown? It asks Claude Sonnet 5.5 for the total as JSON at `medium` effort, and responses often show no thinking at all.

This is a known pattern. When asked for a JSON answer to a task that needs a few steps of working out, Claude Sonnet 5.5 often answers without thinking first. Totaling figures from a document is one such task; applying a rule and ranking items are others. It happens particularly at `low` and `medium` effort, where effort is the setting that controls how much the model thinks.

What helps depends on how the JSON is requested. With structured outputs (response text constrained to a schema) and adaptive thinking, the tool can end its system prompt with `Think the problem through before you answer.` or use `xhigh` effort.